**Grammar compilation in Claude structured outputs**

Grammar compilation is the step in which the Claude API turns the JSON schema of a structured outputs request into a grammar. The API caches the result for optimization purposes, apart from message content, and holds it for up to 24 hours since the schema was last used. That cache doesn't carry the protections for protected health information (PHI) that prompts and responses receive. For this reason, schema definitions must contain no PHI.